**Where do I go to manage the plugins I've already added to Claude?**

In claude.ai or the Claude desktop app, open the list called "your plugins" at claude.ai/customize/plugins/yours. A plugin is a package of skills, MCP connectors, commands, and agents, and this list is where you turn one off, remove it, update it, or disconnect the connectors it came with.

Two other routes lead to the same list. You can go to **Settings > Plugins**, or, if your sidebar shows **Customize**, to **Customize > Plugins**. The list holds more than what you installed yourself: plugins that other people share with you show up there as well.